**Is it okay to close the tab and come back later while Claude Platform on AWS sign-up runs? And where do I paste our private offer?**

Keep the tab open. After you review Anthropic's End User License Agreement, the AWS Privacy Notice and the AWS Customer Agreement, tick the agreement checkbox and click **Continue**, the page displays a **Sign-up in progress** banner. AWS spends a few minutes setting up the AWS Marketplace subscription on your behalf and then redirects you automatically, so stay on that page until it does. As for the offer, you don't supply it yourself. When your organization has a private offer from Anthropic, the Console looks it up and prompts you to accept it in AWS Marketplace.